# How the Claude Office add-in manifest is assembled

The claude-for-msft-365-install plugin, published in Anthropic's anthropics/financial-services repository, configures the Claude Office add-in to call an organization's own cloud instead of Anthropic's API. Its `/claude-for-msft-365-install:manifest` command produces the add-in's manifest XML with that cloud configuration baked in. The work is done by `scripts/build-manifest.mjs`, which fetches the canonical manifest and appends the settings to the taskpane URL.

Settings land in one of two places in that URL. Six sensitive keys go after the `#`: `gateway_token`, `azure_api_key`, `google_client_secret`, `otlp_headers`, `inference_headers` and `mcp_servers`. Every other setting becomes a query parameter. Manifests built with earlier versions should be regenerated and redeployed.

One file is generated per host. The `office` argument serves Excel, Word and PowerPoint from the template `pivot.claude.ai/manifest.xml`. The `outlook` argument serves Outlook mail and calendar from `pivot.claude.ai/manifest-outlook-3p.xml`. Two templates exist because Microsoft's `MailApp` schema is distinct from the `TaskPaneApp` schema that the other three apps share.

A manifest needs only the keys for the cloud path in use:

| Cloud | Keys |
|---|---|
| Vertex | `gcp_project_id` `gcp_region` `google_client_id` `google_client_secret` |
| Bedrock | `aws_role_arn` `aws_region` |
| Foundry | `azure_resource_name` `azure_api_key`, or keyless: `azure_resource_name` plus Entra |
| Gateway | `gateway_url` `gateway_token` `gateway_auth_header` `gateway_api_format` |
| Gateway with `gateway_api_format=vertex` | also `gcp_project_id` `gcp_region` |

In a Vertex manifest, for example, `google_client_secret` follows the `#`, while the project ID, region and client ID travel as query parameters.